A Claude API request that opts into a beta, uses the Excel Skill and sets an effort level needs none of those settings renamed for Claude Platform on AWS. Adaptive thinking carries over as well, along with extended thinking where the model supports it. The pre-built Agent Skills for PowerPoint, Excel, Word and PDF are ready without extra setup, and both they and custom Skills go in `container.skills`. Betas are requested with the standard `anthropic-beta` header.